**Why your application must execute Claude's tool calls**

Suppose you have described a building code lookup function to Claude through the Claude API. When Claude needs a code section, nothing gets looked up on Claude's side. What arrives is only a request to call the function. Running it is the job of your own code, which then hands the output back so that Claude can carry on from there. This cycle of request, execution by your code, and returned result is how tool use works for any tool you define.